A data engineer treats her weekly review job as successful whenever no exception appears. She worries that a run could end quietly with nothing usable and that next week's job would have nothing to continue from.

The absence of a `ResultError` is not enough for the Claude Cookbook recipe "Build a scheduled repository reviewer", which runs on the Python Claude Agent SDK. After each run it checks three values copied from the final `ResultMessage`. The run counts as incomplete if `subtype` is not `"success"`, if `session_id` is `None`, or if the payload (the dict taken from `structured_output`) is empty. For the first run, held in `first`, the check is:

```python
if first.subtype != "success" or first.session_id is None or not first.payload:
    print(f"REVIEW-CYCLE-INCOMPLETE stage=run-1 subtype={first.subtype}")
    raise RuntimeError("run 1 did not complete; there is no session to resume")
```

The `RuntimeError` stops the cycle because a follow-up needs that session id for `resume`.